A Messages API request with no `output_config.effort` value runs at `high` on most Claude models that support the effort parameter. The exceptions are Claude Haiku 5.5, Claude Sonnet 5.6, Claude Opus 5.5 and Claude Opus 5.6, which run at `medium`. Sending `medium` to Claude Opus 5.6 therefore changes nothing compared with omitting it, since an explicit default level and a missing one give identical behavior.